Migrating two hundred old scripts to a new folder layout is the job of an agent that a bioinformatics lab's developer is building. The agent has to run a series of commands that build on one another, and it has to open scripts and correct them.

Two Anthropic-schema client tools cover the work. The bash tool runs shell commands in a persistent session that maintains state, which suits a sequence of dependent steps. The text editor tool views and modifies text files so that Claude can debug, fix and improve code.

For both, Anthropic publishes the schema and trains Claude on it, while execution belongs to the lab's application. Claude sends a `tool_use` block, the application runs the command or applies the edit, and it returns a `tool_result` that tells Claude what happened.